On Deshawn's game-server team, one developer writes Rust in Vim, another in Emacs, and the rest in VS Code. As team lead, he is considering Claude Code and asks whether its analysis of their Rust would come from some unfamiliar tool or from the one his colleagues' editors can already use.

With the Rust Analyzer LSP plugin, it comes from the familiar one. The plugin's listing in the Claude marketplace says that it uses the same rust-analyzer engine used by VS Code, Vim, Emacs, and other major editors. That engine is the official Rust language server, the program behind features such as go-to-definition and find-all-references. The plugin integrates it with Claude Code, so Deshawn can tell his team that the underlying engine is shared with the three editors they work in.